**The 200 response of Delete project document**

Delete project document, the Claude Compliance API endpoint that permanently hard-deletes a project document, answers a successful call with status 200 and a JSON object of three fields:

```json
{
  "id": "id",
  "claude_project_document_id": "claude_project_document_id",
  "type": "claude_project_document_deleted"
}
```

The `type` field confirms the deletion, and `claude_project_document_id` names the document that was deleted. The `id` field is deprecated and always repeats the value of `claude_project_document_id`. The two ID values shown above are placeholders.